**Can one parser handle both Safety Case files and Safety Cases API responses?**

*We already ingest the files from our bucket and are now adding the HTTP route.*

Much of it carries over, because the files use the API's field names. Safety Case files, which Anthropic can write to a bucket in your own cloud account, are another way to read and respond to Safety Cases alongside Claude Platform's Safety Cases API (beta, part of the Compliance API).

The field sets aren't identical. `type` and `organization_id` appear in the API but not in the files. `schema_version`, `transcripts[].object_key`, and `derived_data_object_keys` appear in the files but not in the API. A shared parser must treat all five as optional. Null handling and timestamps differ between the two as well.